One or two per phase is the ceiling for callouts when the `k12-lesson-plan-creation` skill in anthropics/k12-teacher-skills produces Word documents from its `lesson.json` file, because the `callout` block is saved for moments the teacher cannot afford to overlook. The rest of each phase is ordinary script, and watch-fors or confer prompts are written as `labeled` or `instructions` blocks. The standard's exact wording appears a single time, in the target-standard callout, which is built from `standard_code` and `standard_text` in the file's `shared` registry.

```json
{"type": "from_shared", "key": "standard"}
```